`is_error: true` is how an application reports trouble inside a batch action (several `tool_use` blocks in one response) from Claude's `computer_toolset_20260801` toolset. Successful actions get their normal results. The failed action gets `is_error: true` with a text description of what went wrong. Each later, unexecuted action gets `is_error: true` with the halt text `Not executed: an earlier computer action in this turn failed.` Claude reads these outcomes and replans on its next turn.